At 3 a.m., an agent started by a timer on self-hosted Claude Managed Agents may pause for an approval while no one is around to give it, and that wait can occupy a worker for an hour. Two precautions apply to any scheduled deployment. State in the opening message of the run that no person is available for questions, and choose only tools that run without approval.